**Q: What exactly goes in the `multiagent` field to switch on dynamic workflows, and when is it worth doing?**

On a Claude Managed Agents agent, set `multiagent` to this value:

```json
{"type": "multiagent_20261001", "workflows": {"type": "enabled"}}
```

Dynamic workflows were released in beta on October 9, 2026, and requests use the `managed-agents-2026-04-01` beta header. With the feature on, the agent can write a workflow, which is a program that runs many agents in phases and combines their results.

It fits jobs that break into many pieces. Reviewing hundreds of documents is a typical case.